Continuing after a streaming tool runner fails

Suppose an agent built on the Claude API's Python SDK has finished several tool turns when unparseable tool input raises `ValueError`. Looping over the same runner a second time is not possible once it is consumed, and there is no `params` read on the Python runner to get the conversation back out. The progress survives only if the application recorded each assistant turn and tool-result turn during iteration. With that mirrored message history in hand, the fix is a fresh call to the beta helper `client.beta.messages.tool_runner(...)` with `stream=True`, starting from the recorded messages.